Blending a frank warning with customer-facing text can fail in two ways: the customer is alarmed, or the owner never sees the risk. The second happens when a concern is softened into a proposal's assumptions section and nothing is said directly. To avoid both, Claude keeps neutral wording for assumptions in the document and gives its real worries to the owner plainly in chat. Anthropic's Small Business plugin describes this under "burying the risk in the customer document," an entry in the gotchas file of its proposal-builder skill.